To simulate Claude running `ls` without any command executing, a Claude Code mod test needs two things. One is a stand-in answer of the shape `{ result }`, for example `() => ({ result: '...' })` with your own text filled in, registered as a stub with `on('tool.call', ...)`. The other is the call itself, with the tool name and its arguments side by side as fields of a single object passed to `$.tool.call`:

```typescript
await $.tool.call({ tool: 'Bash', command: 'ls' })
```